**Q: So Carvana went beyond alert triage with Claude Tag and had several teams building on it, correct?**

Correct. At the time of Anthropic's case study, half a dozen teams inside Carvana were building multiplayer flows on top of Claude Tag, the AI agent that Carvana uses in Slack. The case study frames this work as bigger than triage and calls it the next frontier for AI coding assistants. "Multiplayer" here refers to several people working together with the AI: Alex Devkar, Carvana's SVP of Engineering and Analytics, described product managers and engineers moving together from a bug or an idea to a shipped solution, starting in the tools where teams already collaborate.